**Permission mode when going back past a resume or `/branch`**

Picking a prompt from before a resume or a `/branch` left the current permission mode in place as of Claude Code 2.1.354 (December 21, 2026). Plan mode prompts were the exception, since choosing one still turns plan mode on. The command in which these earlier prompts are picked, and whose behavior the release changed, is `/rewind`.